Overnight jobs are Daniel's responsibility. He runs Claude Code unattended, and some mornings he finds that requests came back as overloaded, status 529. He has been thinking about wrapping the command in a shell loop that sleeps for a long time between attempts.

Claude Code has a setting for the wait itself. Version 2.1.296, released October 9, 2026, added the environment variable `CLAUDE_CODE_OVERLOADED_RETRY_MAX_DELAY_MS`. It sets a longer maximum delay for the backoff, the pause between attempts, when Claude Code retries an overloaded (529) request.

Daniel sets the variable in the environment of his overnight job so the pauses between retries can be longer, which suits work that nobody is waiting on. The variable concerns retries of overloaded (529) requests, and it needs Claude Code 2.1.296 or later.